**Your first session in Claude's "Ask {org name}" project**

This walkthrough is for a member of a Team or Enterprise organization where enterprise search, Claude's dedicated project for searching company knowledge, has been set up by an Owner.

**Find the project.** When the feature is enabled for your organization, the project is starred in your sidebar by default. Click "Ask {org name}", where the placeholder is the name that was chosen during setup.

**Connect and sign in.** A guided onboarding flow leads you through connecting the recommended services. Authenticate with the ones you want to search, such as Slack, Google or Microsoft 365. Each integration is called a connector, and enabling more of them makes your search results more comprehensive.

**Ask well.** Name the sources, as in "Search Slack and Google Drive for discussions about the Q4 product launch." Give a date range, as in "Summarize emails from last week about the budget review." Several sources can be combined in one request. For thorough research, ask Claude to search one source at a time and then synthesize the findings.

**Adjust the tools afterwards.** To enable additional connectors, click "Connect" in the project's Instructions section and allow access to the tools shown in the modal. To switch a specific connector on or off, open the project and click "Search and tools" in the lower left. Those changes apply to new conversations in the project.

**Tidy the sidebar.** If you want to unstar or hide the project, click the "..." next to it and select "Unstar".